A solar-installer CRM team wants old automated reviews of its lead-qualifying agent to age out, and a developer proposes trying a value to see what happens. On self-hosted Claude Managed Agents, this isn't a setting to experiment with.

`risk_detection.retention_age` sets how long risk detection, the feature that flags risky sessions, keeps reviews and past checks. It has no value by default, and then nothing is deleted.

```yaml
risk_detection:
  retention_age: 672h
```

Deletion begins about a minute after the change is applied. It can't be undone, and it continues even if risk detection is turned off.

Values under `672h` get special handling. If you set `serve: true` yourself, the server doesn't start. If `serve` isn't set and the server offers risk detection, it substitutes `672h` for the shorter value and still deletes data.